**The `tools` entry for the text editor in Python**

The `tools` argument of `client.messages.create` in the Anthropic Python SDK is where the text editor tool is offered to Claude. Its entry needs just two keys, `type` and `name`:

```python
import anthropic

client = anthropic.Anthropic()

response = client.messages.create(
    model="claude-opus-5-6",
    max_tokens=1024,
    tools=[{"type": "text_editor_20250728", "name": "str_replace_based_edit_tool"}],
    messages=[{"role": "user", "content": "Add docstrings to primes.py."}],
)
```

An optional third key, `max_characters`, controls truncation when viewing large files and is compatible only with `text_editor_20250728` and later versions.